A prompt cache read has no single price across Claude models; it is a percentage of each model's base input price, in three tiers:

- 2.5%: Claude Fable 5.2, Claude Mythos 5.2, Claude Fable 5.1, Claude Mythos 5.1
- 5%: Claude Opus 5.6, Claude Opus 5.5, Claude Sonnet 5.6, Claude Sonnet 5.5
- 10%: other models

On Claude Fable 5.1, for example, 2.5% of the $10 input price gives $0.25 per million tokens.